**Row labels in the Claude Code session picker**

A row label identifies a session in Claude Code's session picker, the list opened by `/resume` or `claude --resume`. Claude Code uses the first of these that exists:

1. The name the user set.
2. The AI-generated session title.
3. A conversation summary.
4. One of the user's prompts.

Sessions created with `/branch` or `--fork-session`, both of which copy a conversation, get their own session IDs and appear as separate rows.